**Q: Migration Kit deny rules: when on, when off?**

In the Claude Code Migration Kit, a starter kit for large-scale language migrations that runs as six steps driven by numbered prompts, the human installs `settings.json` before prompt 03. That timing matters because Step 2's pilot needs the deny rules, which block commands such as builds and tests, already live. The rules then remain active through Step 4, which corresponds to prompt 05. Later, the test denies are re-activated for Step 6's fix loops, where fixer agents read failure evidence and only the build daemon re-runs tests.